Every failed call in an online shop's Go batch job gets requeued five times. The job writes product descriptions with the Claude API, and one night a typo in the model ID sends the whole catalog around that loop without a single success.

The Claude API Go SDK gives the job enough information to treat these cases separately. Failed HTTP responses arrive as `*anthropic.Error`, and its `StatusCode` says what happened. A 404 points to a bad model ID or resource, and it isn't retryable. A 429 is a rate limit, which calls for backing off and retrying. The exception is a 429 caused by a monthly spend cap, which isn't retryable.

```go
var apierr *anthropic.Error
if errors.As(err, &apierr) {
    switch apierr.StatusCode {
    case 404:
        // stop: fix the model ID or resource
    case 429:
        // back off and retry
    }
}
```